Updating an app's UI or store from an event payload is the last step of a sequence that begins well before the event arrives. The app first obtains the relevant helper or session object, calls an async method, and then handles the event callback and the state transitions. This four-step order is the usage pattern that the partner-built Zoom plugin's video-sdk skill, in Anthropic's knowledge-work-plugins GitHub repository, gives for the Zoom Video SDK Flutter wrapper.